Members of a yoga studio tap the button to enter a live class in the studio's app, and some of them sit on a spinner that never ends. The studio's contract developer built the app in Flutter with the Zoom Video SDK and needs to know where to look first.

For a join that fails or stalls, the Flutter troubleshooting guide in the Zoom plugin for Claude (a partner-built plugin in Anthropic's knowledge-work-plugins repository) lists three checks:

1. Validate how the JWT (JSON Web Token) is generated, and check its expiry.
2. Ensure that `sessionName` and the join config fields are valid.
3. Verify that SDK initialization completed before the app calls `joinSession`.

The first two checks cover what the app supplies for the join. The third is about order: starting initialization is not enough, because it has to have finished before `joinSession` runs.